If a Claude API response asks for both `list_calendar_events` and `create_calendar_event`, two outputs go back, and each must be attributable to the right request. The link is an identifier. Claude gives each `tool_use` block a unique `id`, and the application copies it into the matching `tool_result` block under the name `tool_use_id`. Failed calls are matched the same way, as this Python error result shows (`block` is the request, `exc` the caught exception):

```python
{
    "type": "tool_result",
    "tool_use_id": block.id,
    "content": str(exc),
    "is_error": True,
}
```